Every Monday, Viktor finds a list of failed sessions on his team's self-hosted runner for Claude Code. Most of them never broke. Claude had asked a question, the developer had gone home, and the time limit that Viktor set with `--kill-session-after-min` had killed the session and logged a failure. He was considering removing the limit.

He can keep it. Claude Code 2.1.260 (September 3, 2026) changed how the self-hosted runner's `--kill-session-after-min` flag treats a session that is only waiting on its user. The runner releases such a session instead of killing it and reporting a failure. A released session is paused and can be resumed on the next message, so the developer replies the next morning and carries on.

The gentler handling applies to sessions whose only activity is waiting on the user. Viktor needs the runner on 2.1.260 or later.